**Q: `modelOverrides` in Claude Code. Syntax?**

It goes in a Claude Code settings file as a JSON object. Each key is an Anthropic model ID, and each value is the provider ID to send in its place. This example maps two Opus versions and one Sonnet version to Amazon Bedrock application inference profile ARNs:

```json
{
  "modelOverrides": {
    "claude-opus-4-7": "arn:aws:bedrock:us-east-2:123456789012:application-inference-profile/opus-prod",
    "claude-opus-4-6": "arn:aws:bedrock:us-east-2:123456789012:application-inference-profile/opus-46-prod",
    "claude-sonnet-4-6": "arn:aws:bedrock:us-east-2:123456789012:application-inference-profile/sonnet-prod"
  }
}
```

With this in place, choosing Opus 4.7 in the `/model` picker sends the `opus-prod` ARN, while Opus 4.6 goes to `opus-46-prod` and Sonnet 4.6 goes to `sonnet-prod`.